Grace runs one agent session with permission checks bypassed and several ordinary sessions beside it. They send each other messages, and she wants to see a message before it reaches the session that acts without asking. She also wants her log to show which notifications came from another session.

Version 0.3.224 of the Claude Agent SDK for TypeScript added the `crossSessionInbound` and `dialogExpiry` settings for cross-session messaging. Messages sent to a session running with bypassed permissions are held for the user's approval, and messages to other sessions auto-deliver. Grace therefore approves what reaches her bypassed session, while the ordinary sessions receive messages directly.

For the log, the same version added `subkind: 'peer-send-message'` to the `task-notification` member of `SDKMessageOrigin`. That value marks a notification raised by a cross-session `SendMessage`, so she can filter on it.